**Common project structure of Zoom Team Chat sample apps**

The common project structure in the Zoom plugin's Team Chat samples reference describes how Zoom's Team Chat sample apps organize their folders. `routes/` contains webhook handlers and, if needed, OAuth flows. `utils/` contains Zoom API wrappers, token management and input validation. `models/` and `views/` appear if applicable, and `server.js` is the Express app.

```
sample-app/
├── routes/
│   ├── webhook.js           # Webhook handlers
│   └── oauth.js             # OAuth flows (if needed)
├── utils/
│   ├── zoom-api.js          # Zoom API wrappers
│   ├── auth.js              # Token management
│   └── validation.js        # Input validation
├── models/                  # Database models (if applicable)
├── views/                   # Frontend templates (if applicable)
├── server.js                # Express app
├── .env.example
└── package.json
```